Claude Code 2.1.203 added a warning when a login is about to expire, so the user can re-authenticate before background sessions are interrupted. It put a grey ⏸ badge in the footer during manual permission mode and gave VS Code a Settings toggle called "Enable Remote Control for all sessions". For MCP, the release added the session's additional working directories to `roots/list`, with `notifications/roots/list_changed` sent when that set changes.